For equity research, credit analysis and portfolio optimization, a financial institution building AI agents can start from patterns that are already configured and that bring together web search, document analysis and quantitative modeling. Anthropic calls these patterns Agentic Research Workflows and includes them among the specialized tools of its Financial Analysis Solution (FAS).